"Where did that transfer go?" Priya, a nurse, remembers moving some tokens last spring but cannot recall whether it happened on one of her two exchanges or on one of the blockchains she uses. Opening each account in turn would take her whole evening off.

Her history is already in Summ, the crypto tax reporting service, so the Summ connector on the Claude marketplace offers a shorter route. The connector gives an AI assistant direct access to a Summ account, and its listing says that once connected, a user can ask the assistant to search and filter transactions "across every connected source, exchange, and chain." The reach is limited to what has been connected to Summ. Priya describes the transfer in plain language and asks for a search covering all of her connected sources together.